**A free plan limited to a few links a day**

A resume-of-the-news app for commuters lets free users have a set number of links read daily. To enforce this, the developer counts URLs in each message, but the tally is a guess, since a pasted link is not proof of a fetch.

The Messages API reports the figure. When Claude's web fetch tool is used, the response's `usage` object includes `server_tool_use.web_fetch_requests` beside the token counts. A response with one fetch and a completed analysis ends like this:

```json
{
  "usage": {
    "input_tokens": 25039,
    "output_tokens": 931,
    "server_tool_use": {
      "web_fetch_requests": 1
    }
  },
  "stop_reason": "end_turn"
}
```

The app adds `web_fetch_requests` to the user's daily total. To cap fetches within a single turn, the tool definition accepts `max_uses`, which has no default limit and also counts failed fetches.